"How Anthropic's sales team run their week with Cowork" is an on-demand webinar from Anthropic. Its two featured speakers both belong to Anthropic's sales team: Travis Bryant, Head of US Mid-Market GTM, and Brittney Tong, Growth Account Executive. In the session they show some of the Claude Cowork workflows that they use every week, namely a daily briefing, a Friday forecast and an overnight account-scoring routine.